Crustdata's plugin for Claude supports prospecting by building lead lists. A list can hold companies and decision-makers that fit an ideal customer profile, the description of the customer a business wants to reach. The marketplace listing says 150+ filters are available and names seven of them: job title, seniority, industry, location, headcount, funding and technologies. The plugin can also count matches, which serves to size a market.